**Why the last file event may not hold the whole file**

Reading only the most recent change to a file in a Claude Managed Agents beta session can leave you with a fragment, since some changes log just the text being replaced and its replacement. Only a full save logs the entire file. The final version is therefore the full save plus each subsequent patch, applied in sequence. Within `agent.tool_use` events, the full save is the `write` call and the patch is the `edit` call, handled in Python like this:

```python
if ev.name == "write":
    content = ev.input["content"]
elif ev.name == "edit":
    content = content.replace(ev.input["old_string"], ev.input["new_string"], 1)
```